Which countries a company can hire in, which onboarding steps are still outstanding, and who its global workers are: these are questions Claude can help with under one condition. The customer has to be hiring through BambooHR's employer of record offering. For such customers, the BambooHR listing in the Claude marketplace names these three views in addition to its employee, time off, reporting, hiring and goal features.